**Which extra event types should my stream handler expect once dynamic workflows are switched on for an agent?**

Seven. In Claude Managed Agents (beta, header `managed-agents-2026-04-01`), a session whose agent has dynamic workflows turned on receives these on the session's stream:

```
workflow_run.created
workflow_run.status_running
workflow_run.status_idle
workflow_run.status_ended
workflow_run.error
workflow_run.phase_started
workflow_run.phase_ended
```

All of them include `workflow_run_id`, so you can group events by run. The spelling of that field depends on the SDK language: Java uses `workflowRunId`, PHP uses `workflowRunID`, and C# and Go use `WorkflowRunID`. One exception needs handling: on `workflow_run.error`, the ID is `null` when no run was created.